A support manager has a customer on day three of an email thread about rising errors, still without a cause. Deepgram, which builds speech-to-text and text-to-speech models, used to have the same problem. When a customer reported a spike in text-to-speech errors, an engineer pulled logs and metrics by hand, pieced them together and wrote a response, often across a multi-day back-and-forth. Two things slowed it down: the data lived in five places, and the engineer who fielded the report wasn't always the owner of the affected service. According to Anthropic's case study, triage with Claude now returns verified root causes in minutes, using agents that verify their own diagnoses.